# Order of operations: what to settle before accepting the Enterprise Frontier Safeguards terms

An Organization Admin gets access to Enterprise Frontier Safeguards (EFS), in beta on Claude Platform, by accepting its terms. Several items belong ahead of that moment.

**Early: the AWS exception.** If the bucket will be on Amazon S3 and your AWS organization blocks outside accounts through resource control policies (RCPs), request an exception for Anthropic's AWS account at the start.

**Before accepting: choose the organization.** For a company that has or needs a Business Associate Agreement (BAA), Legacy Zero Data Retention (ZDR) decides this. Without Legacy ZDR, use an organization that has no protected health information (PHI) in any workspace. With it, EFS runs in a new organization, and the Anthropic account team should hear about that organization before the terms are accepted.

**Throughout: protect the current organization.** When a company has both a BAA and Legacy ZDR, its current organization might already contain PHI and must not receive the no-PHI record, Anthropic's record of a confirmation that an organization processes no PHI. Avoid requesting the record, linking that organization from another one, or answering **No** to its PHI question.

**Before accepting: know what can be undone.**

- Access can't be removed on your own; contact the account team.
- A customer-managed key stays attached permanently.
- A customer-owned bucket can be changed or dropped, but dropping it takes the workspace off EFS.

**On accepting.** The Compliance API turns on for the organization. No workspace gets EFS yet; an Organization Admin enables it per workspace in the Claude Console.